Lucía inherited the administration of her university lab's Anthropic organization. She suspects that several spending caps were left behind by finished projects, and she wants a Rust tool to see them all, inspect one, and remove the stale ones.

In the Anthropic Rust SDK, the beta resource `client.beta().organization().spend_limits()` covers each step.

To see every cap, `list(SpendLimitListParams)` sends `GET /v1/organizations/spend_limits` and returns `Page<BetaSpendLimit>`. To inspect a single one, `retrieve(SpendLimitRetrieveParams)` sends `GET /v1/organizations/spend_limits/{spend_limit_id}` and returns `BetaSpendLimit`. To remove it, `delete(SpendLimitDeleteParams)` sends `DELETE /v1/organizations/spend_limits/{spend_limit_id}`, and its result is a `SpendLimitDeleteResponse` rather than a `BetaSpendLimit`.

```rust
// params: SpendLimitListParams
client.beta().organization().spend_limits().list(params).await
```

Each of these types is what she gets after awaiting the call.